Converting between Java objects and the JSON of the Claude API is work that the Anthropic Java SDK delegates to a third-party library. A project left at the default gets version 2.19.4 of it, and anything from 2.13.4 upward is compatible. Someone who stays on an older release and runs into one of its bugs is expected to upgrade, as the SDK has no workaround for every such bug. That library is Jackson.